So that Claude can query a tool, take action and report back in the Slack thread where work is happening, admins configure access a single time; other team members only need to type @Claude. In the organization's systems, Claude operates under an identity of its own. Anthropic's Claude Tag handles this setup for tools with an API through Agent Identity.